Learning by doing, a few minutes at a time, is the format of one Claude Academy course for life scientists. No lesson runs shorter than 2 minutes or longer than 7, and the majority ask the learner to complete a practical exercise inside Claude. That course is AI Fluency for Scientists, now in beta.